**Searches missing from the transcript**

Chloe edits a newsletter and uses an agent her developer built to gather background material. The agent's replies clearly drew on web searches, but the activity log never listed them, so she could not see what had been looked up.

The developer traced it to an old version of the Claude Agent SDK for Python, in which server-executed tool calls and their results were silently dropped. Version 0.1.65 added two content block types to surface them: `ServerToolUseBlock` and `AdvisorToolResultBlock`. Examples of such server-executed tools are `advisor` and `web_search`.

After upgrading, the developer extended the log's rendering code to recognize the new blocks:

```python
def is_server_activity(block) -> bool:
    return isinstance(block, (ServerToolUseBlock, AdvisorToolResultBlock))
```

Chloe's log now includes an entry whenever one of these blocks appears.